**Starting a rule's classifiers together or one after another**

By default, the classifiers that belong to a Claude Approvals rule (`repo/change_risk` and `claude/code_review` are examples of classifier names) start in turn. To have them start together, set `run: parallel` in `.claude/approvals.yml`, the file that defines pull request approval rules. The key can sit in two places. At the top level it sets the default for every rule in the file, and on a rule it sets that rule's behavior alone. The in-turn behavior is named `sequential`, so a rule in a `parallel` file can opt back with `run: sequential`.